Two developers at a bike-rental app each edited the settings file of their self-hosted Managed Agents server in the same week. One added a `mail` section for the host and port. The other pasted a second `mail` section at the bottom for the username. They were preparing email for risk detection, the feature that reviews agent sessions and flags risky ones. The server log now says:

```
a key is written twice
```

This settings error points to two sections in the settings file that carry the same name. The fix is to merge them. Here, that means one `mail` section holding `mail.host`, `mail.port` and `mail.username` together, with the duplicate section gone. When the file has a single section of that name, restart the server.